Marguerite, an IT administrator at an architecture firm, is building an automation job that pushes the firm's default Claude Code configuration. Her secrets vault holds several Anthropic keys, and she needs to know which one belongs in the job.

For `POST /v1/organizations/claude_code/managed_settings/rbac_group_default`, the Claude API endpoint that sets, replaces or clears the default Claude Code managed settings, the accepted credential is an organization-level Admin API key. That key must carry the `write:claude_code_managed_settings` scope. Marguerite should choose a key that meets both conditions: Admin API key at the organization level, with that exact scope.

The key goes in the `Authorization` header as a bearer token:

```bash
-H "Authorization: Bearer $ANTHROPIC_API_KEY"
```

The endpoint is part of the Claude Code Managed Settings API, which is in beta for Claude Enterprise organizations only, and every call also requires `anthropic-beta: ce-claude-code-managed-settings-2026-10-06`.